Blueprints, entities, scorecards and actions are the four Port object types that have both a list tool and an upsert tool in one Claude plugin. The list tools use plural names: `list_blueprints`, `list_entities`, `list_scorecards` and `list_actions`. Their upsert counterparts use the singular: `upsert_blueprint`, `upsert_entity`, `upsert_scorecard` and `upsert_action`. All eight come with Port IO, the Claude marketplace plugin that connects Port's context lake and software catalog to Claude.